An engineering organization has moved its launch tickets from one tracker to another, and its product counsel also wants accessibility examined more closely in future reviews. She needs to know which settings those two changes touch.

Both are in the profile edited by the `/product-legal:customize` skill of the claude-for-legal product-legal plugin. The tracker belongs to the Launch review process group, which covers intake (Jira, Linear, Asana or a doc), the review SLA, launch tiering and PRD location. Accessibility belongs to the Review framework group, which holds the categories that launches are reviewed against (privacy, IP, safety, claims, regulatory, accessibility, security, etc.) and the depth given to each.

The skill handles one change at a time, so she would update intake first and then raise the depth for accessibility.